**Q: I'd love a hook that actually looks through my repo before it says yes or no, kind of like a reviewer. Can Claude Code do that, or can hooks only run scripts?**

Hooks aren't limited to scripts, and the handler you're describing is an agent hook, declared with `type: "agent"`. When it runs, Claude Code spawns a subagent that can use tools like Read, Grep and Glob to verify conditions, and the subagent then returns a decision.

That tool access separates it from a prompt hook (`type: "prompt"`), which is a single-turn evaluation by a Claude model. Keep in mind that agent hooks are experimental and may change, so a configuration that depends on them may need updating later.